**A stable key for per-group plugin reports**

A report of plugin usage per RBAC group should not be keyed on the group's display name, because the Claude API returns null for that name, `rbac_group_name`, once the group is deleted or if the name cannot be resolved. The dependable key is the tagged identifier beginning with `rbac_group_`, spelled as in the spend-limits API. It shows up on a row only if the request grouped by that dimension with `group_by[]`. In Get Plugin Usage (`/v1/organizations/analytics/plugins`), both the dimension and the field are named `rbac_group_id`.